A developer is reading through Anthropic's Claude for Financial Advisors plugin to adapt it for her firm. She is tempted to hard-code a naming pattern for one platform's tools, since it seems obvious what they would be called.

The plugin's alts-brief skill rules that shortcut out. It tells Claude not to guess at a tool-name prefix like `mcp__icapital__*`, because real connector tool names use opaque, unpredictable prefixes. Claude is instead to take the names from its own tool list. When a platform's tools aren't in that list, it is to run `ToolSearch` by the system's own name, such as iCapital, Addepar or CAIS. The names that come back are handed to the read, the dispatched data pull for that platform. If no names come back, the dispatch says so, and what the read returns determines whether the platform is connected.